When a deal team is short on time for an initial screen of a target's contracts, six columns can go first: who the counterparty is, the effective date, the term, change of control, assignment and termination for convenience. Their ids are `counterparty`, `effective_date`, `term`, `change_of_control`, `assignment` and `termination_for_convenience`, and the wider schema follows after the team has set priorities. The claim that these 6 answer 80% of early deal questions is made by the claude-for-legal tabular-review skill's reference file from Anthropic, `ma-diligence-columns.md`.